**Supported API format for a Claude Code LLM gateway**

A supported API format is a requirement for any LLM gateway that serves Claude Code: whichever product provides the gateway, it must accept one of the formats Claude Code supports. The Anthropic Messages API is the one most gateways serve, at this endpoint:

```
POST /v1/messages
```

The steps for rolling a gateway out to an organization, including the test requests at their checkpoints, assume this format.